"Never share" is the stricter of two tiers into which Anthropic sorts sensitive information for the automated message checks in Claude Duet, its agent that reads and sends messages for a user. The tier covers information like sign-in credentials, full card and bank account numbers, and government ID numbers. Claude Duet can come across such details in places like an email or a message the user sends it. It is instructed never to share them with anyone, even if the user asks.